**`safeguards_storage` for zero data retention organizations**

`inference_data_privacy.safeguards_storage` in the Claude API's beta Update Workspace method sets where data retained by Anthropic's safeguards systems goes, and it has extra effects for organizations with zero data retention. For them, `none` turns retention off and detaches this field's External Storage, while changing to `external` turns retention on. A change to `internal` (no External Storage) has to be made in the Console. The field requires the `anthropic-beta` value `efs-2026-10-01`.